Hannah, a landscape architect, paid for train tickets and a hotel out of her own pocket while visiting a client's site. She wants the money back from her employer and would rather describe the costs in a conversation than fill in a form.

Her firm uses Light, a finance platform covering spend, bills, cards and accounting. The Light connector in the Claude marketplace lets a user ask Claude to draft expenses and submit them for reimbursement, once the connector is connected. Its tool list includes three entries on this subject: `get_draft_expenses`, `get_reimbursement_profile` and `get_reimbursement_status`. Hannah can ask Claude to draft an expense for the train fare and the hotel, and then to submit them for reimbursement. Claude does this on her behalf, within her own Light account and permissions.